An epidemiologist starts a long analysis, leaves for a meeting, and returns to find Claude stalled at the second step, waiting for her permission. She has taken to sitting by the screen and approving each request.

Claude Science (beta) can ask less often. In the message box she opens the permission setting and selects **Auto**. From then on, Claude continues through the work without pausing to ask about each step. Automated safety checks run before it takes most actions, though not every action.

The setting hasn't reached everyone. If her message box shows **Chat** and **Cowork** as separate options, she doesn't have it yet. The Help Center article "Claude Cowork and chat are one Claude" at https://support.claude.com/en/articles/16761823 explains this.